A newsroom uses Claude in a headline-testing tool and hosts the retained data in its own Amazon S3 bucket. Its systems editor asks whether Anthropic's reading access lets it browse the whole bucket or only certain folders.

For an Enterprise Frontier Safeguards (EFS) customer-held bucket, the CloudFormation template defines a read role, `anthropic-efs-${RoleDigest}-read`, in which RoleDigest is the stack's 20-character naming value. The role fetches objects and versions with `s3:GetObject` and `s3:GetObjectVersion`, and it lists them with `s3:ListBucket` and `s3:ListBucketVersions`. Both grants stop at the same folders, and listing is limited by a prefix condition:

```yaml
s3:prefix: ["slab/*", "safeguards-data/slab/*", "media/*", "safeguards-data/media/*", "slab-manifest/*", "safeguards-data/slab-manifest/*"]
```

Folders such as `transcripts/` and `inventory/` fall outside this role's grants. Its only key permission is `kms:Decrypt` on the bucket's KMS key, through S3 only. Other roles in the seven-role stack carry their own grants, so a full answer covers those as well.